# Worked Example: A Postdoc's First Month with the Meta-Framework

Suppose a postdoc has a vague area of interest and decides to follow Skill 9 (Meta-Framework), a reference file of the scientific-problem-selection skill in the bio-research plugin of Anthropic's knowledge-work-plugins repository. Skill 9 orchestrates the eight other skills of problem selection.

In the first week she follows its four opening steps. She puts a block of 1-2 hours in her calendar, which is the amount suggested for a start. She writes down her background, her goals and her constraints. She begins Skill 1, Intuition Pumps, where project ideas are generated, and she tells Claude her starting point: an area of interest with no specific problem yet.

Over the month she works through Skills 1-4, which the Meta-Framework labels the foundation. They produce a Problem Ideation Document, a Risk Assessment Matrix, an Impact Assessment Document and a Parameter Strategy Document. Before going further she shows this work to her mentor as an alignment check. If that conversation calls for major changes, she iterates. She then completes Skills 5-8, the execution planning group.

According to the Meta-Framework's closing words, the complete workflow involves about 2 weeks of intensive planning, and each step builds on the last. By its account she would come away with four things:

- comprehensive documentation
- clear decision criteria
- communication materials
- living documents, meaning files she keeps updating for ongoing guidance